**I tag my Claude Code usage with `/tags`, and I run agent team teammates in iTerm2 panes. Their usage is showing up without my tags. What did I miss?**

The missing piece is tmux. Usage from teammates that run in iTerm2 panes without tmux isn't tagged. So when you combine split panes, the display mode where each teammate of an experimental Claude Code agent team gets its own pane, with usage tags set through `/tags`, use tmux.

You can stay in iTerm2 while doing that. Running `tmux -CC` in iTerm2 counts as using tmux, and it is also the suggested way into `tmux`. Start it, run `claude` inside it, and ask Claude to spawn your teammates there.